**My agent's prompt tells it to read and write memory files under a mounted path. Will those instructions make sense if the agent runs on Amazon Bedrock?**

They won't match how Amazon Bedrock exposes memory. There, a Claude Managed Agents memory store (the beta feature that keeps information across sessions) is not a directory mounted in the sandbox. The agent reaches the store through memory tools that the service runs, so wording that points it to a mounted memory folder describes something that isn't present.

Follow AWS's documentation to set up memory stores on Amazon Bedrock. The beta header is different on this platform too: memory store requests use `managed-agents-2026-04-01`, and you shouldn't send `agent-memory-2026-07-22`, the header used on the other three supported platforms.